After a server restart, a survey-analysis assistant on Claude Sonnet 5.5 has lost its in-memory list of tabulation jobs. The developer hopes to ask Anthropic's side which calls are still outstanding and which have gone on too long.

With async tools, the Claude Messages API holds no such record. It doesn't report which calls are running, it measures no timeout, and it keeps no connection open during a wait. A call's state is read only from the conversation: a call whose first `tool_result` block has `status: "running"` is running until a final result, any `tool_result` block without that status, is in `messages`.

Keeping track of the running calls is the application's job, along with running the work and doing the waiting. The tabulation jobs need a record on the developer's side, and each outcome reaches Claude only when the application sends it.